A developer who wants to test more items per request, or a different concurrency, on a Claude API workload measures it differently from other latency levers. For these two, the entire job is timed at the concurrency that production uses. Every other comparison on the eval runs under a single setting that doesn't move from the start of the search to its end. That setting is the total concurrency of the measured latency search.